`compaction_control` in the Anthropic Python SDK (0.74.1 or later) works together with `tool_runner`, which means it covers agentic workflows that use tools. It compresses conversation history into a summary automatically once a token threshold is passed. The November 24, 2025 Claude Cookbook notes that, under this SDK-based approach, a simple chat application without tools implements compaction manually on the same principles: track tokens, request a summary at the threshold, and replace the history. Separately, the cookbook recommends server-side compaction for Opus 4.6, which handles context management without any SDK-level configuration.